A ceramics teacher posts about her studio on several networks and already uses Claude for much of her writing. She wonders whether something she can attach to Claude would handle scheduling for the places where her students follow her, which include Bluesky and Mastodon as well as the bigger sites.

Claude's marketplace has an entry that fits: Typefully - Social Media Scheduler, at claude.com/marketplace/plugins/typefully. The entry describes it as a "Social media scheduler for great writing on X (Twitter), LinkedIn, Substack, Threads, Bluesky, and Mastodon." Both of her smaller networks are among those six platforms. To start, she opens that marketplace page and uses its "Add to Claude" option, which opens in a new tab.